gtm-cleanup is one of the skills in Google Tag Manager Skills by PaidSync.ai, a plugin in the Claude marketplace. It finds what a Google Tag Manager container no longer needs and plans a safe cleanup. The items it looks for include paused tags, Universal Analytics tags, triggers and variables that nothing uses, unused built-in variables and duplicate tags.